A scanned or image-based PDF with few or no text labels calls for a different method than a PDF whose labels can be extracted. In Anthropic's pdf skill, Claude decides by checking `form_structure.json` after running `extract_form_structure.py` on the non-fillable form. Few or no labels in a scanned document lead to "Approach B: Visual Estimation". Meaningful labels, that is, text elements matching form fields, lead to the method that FORMS.md in anthropics/skills prefers, "Approach A: Structure-Based Coordinates".